The stakeholder-update skill, part of Anthropic's Product Management plugin, lists six elements for a launch announcement. The announcement says what launched and why it matters. It then gives key details, which the skill breaks down as scope, availability and limitations. The remaining three elements are success metrics, the rollout plan and feedback channels.